Priya maintains an MCP SDK and keeps finding two proposals about protocol testing, SEP-1627 and SEP-2484. She wants to know which one governs where tests belong before she contributes one.

SEP-2484 is the one to follow. A SEP is a numbered proposal for changing the Model Context Protocol or its process, and SEP-2484 is a Process SEP, created 2026-03-27, that reached Final status. It supersedes SEP-1627 (Conformance Testing). It does so by accepting the MCP conformance repository as the canonical home for conformance tests, which are executable checks of what every implementation must do, and by giving that repository a formal role in the SEP lifecycle. Priya should therefore send her test to the conformance repository. SEP-2484 is preserved as a record of the design as accepted, so the current MCP specification and its changelog hold the authoritative requirements.